A corporate development manager must value two acquisition targets. One is a fast-expanding software firm and the other is an old packaging maker whose sales barely move. She wonders how many years ahead to forecast for each.

The dcf-model skill, which guides Claude in building discounted cash flow (DCF) valuations and sits in the model-builder plugin of Anthropic's anthropics/financial-services GitHub repository, ties the projection period to the kind of company:

- **5 years** is the standard for most analyses.
- **7-10 years** suits high-growth companies with a longer runway.
- **3 years** suits mature, stable businesses.

By that guidance, the software firm would get seven to ten years of explicit forecasts and the packaging maker would get three. A target that is neither high-growth nor especially mature would get the standard five.